An application hosting the anthropics/commerce-agents merchant agent on the Claude Agent SDK records an operator's approval as a temporary mark on a staged change. The mark is set once the operator says yes, stays while the agent is asked to apply the change, and is removed when that turn has returned:

```python
toolset.host_approve(change.change_id)
...
toolset.host_clear(change.change_id)
```

Here `toolset` is the object returned by `make_options` in `merchant_agent_sdk`, and the staged, still unmarked changes to loop over come from `toolset.pending_host_approvals()`.